An inventory job at a Claude Enterprise insurer keeps missing some of the company's Claude add-ons. Its author, Mei, stops fetching as soon as a batch comes back short or empty, taking that as the end of the list.

That test is wrong for the List Plugins endpoint of the Claude API, `GET /v1/organizations/plugins`. The response has two fields: `data`, an array of Plugins, and `next_page`, a string or null. A page may hold fewer Plugins than the `limit` page size, even none, while `next_page` is still set. Mei should pass the token as the `page` query parameter (at most 2048 characters) and continue until `next_page` is null.

```bash
curl 'https://api.anthropic.com/v1/organizations/plugins?page=page_MjAyNi0wOS0xNlQxNDowNTowOVo' \
    -H 'anthropic-version: 2026-10-21' \
    -H "Authorization: Bearer $ANTHROPIC_API_KEY"
```

The Plugins API is unavailable to Claude Platform (Claude Console) organizations and those with HIPAA readiness enabled.